A sysadmin at a small engineering shop has a single server where another application already occupies port 8080. Nothing sits in front of the machine to handle HTTPS, so the Claude sign-in service will have to present the certificate on its own.

The `listen` block of the Claude apps gateway's `gateway.yaml` controls where the gateway serves. `host` is the bind address, with default `0.0.0.0`, and `port` is the bind port, with default `8080`. The optional `tls.cert` and `tls.key` fields take PEM paths when the gateway terminates TLS itself.

```yaml
listen:
  port: 8443
  public_url: https://claude-gw.example.com:8443
  tls:
    cert: /etc/gateway/cert.pem
    key: /etc/gateway/key.pem
```

Because the default `host` isn't a loopback address, `public_url` is required here as well.